During a staged rollout, a hospital supplier's IT contractor wants the app installed on every desk but idle until training day. She switches off chat, tasks and coding in the configuration, and the app responds with a validation warning.

Her devices run Claude Desktop on third-party (3P) with `desktopHome` unset and Unified Claude, the experience that combines chats and tasks, off, as happens in some earlier versions. In that state, a configuration that leaves `chatTabEnabled`, `coworkTabEnabled` and `isClaudeCodeForDesktopEnabled` all off isn't applied as written. Claude Desktop ignores the `false` in `coworkTabEnabled` and shows the validation warning.

The rule is tied to all three keys being off together, and it holds while `desktopHome` is unset and Unified Claude is off. With Unified Claude on, or with `desktopHome` set to `off`, Claude Desktop ignores `chatTabEnabled` and `coworkTabEnabled` altogether.